`params` and `custom_id` are the two fields of every entry in the `requests` list that creates a Message Batch, a group of Messages requests that the Claude API's Message Batches API processes asynchronously. `params` carries standard Messages API parameters such as `model`, `max_tokens` and `messages`. `custom_id` is a unique identifier of 1 to 64 characters, limited to letters, digits, hyphens and underscores, matching `^[a-zA-Z0-9_-]{1,64}$`.

```json
{
  "custom_id": "product-0042",
  "params": {
    "model": "claude-opus-5-6",
    "max_tokens": 1024,
    "messages": [{"role": "user", "content": "Describe a ceramic mug."}]
  }
}
```